Amazon Bedrock and Amazon Bedrock (bedrock-runtime) are separate listings for keep-tail compaction, and their models do not match. The feature, in beta on both, summarizes older turns of a Claude conversation and resends recent turns word for word. Six models appear on bedrock-runtime alone among the two: Claude Fable 5.2, Mythos 5.2, Opus 5.6, Opus 4.6, Sonnet 5.6 and Sonnet 4.6. One model runs the other way, since Claude Mythos 5 is in the plain Amazon Bedrock listing and absent from bedrock-runtime.